Suppose a team wants a spreadsheet built, scored against written criteria, and reworked until it passes, and needs to know which part of Claude Platform to call. The scored, repeating loop is the outcomes feature, and the API that offers it is Managed Agents. Two conditions describe that support. The status is beta, and the model coverage is all models, so the team's choice of model does not rule outcomes out once it builds on the Managed Agents API.